An unchanging prompt can still lead to progress when the files around it change. Whatever Claude wrote in an earlier pass remains in files, so the next pass starts with modified files and git history to read, even though the instructions are identical every time. Improvement comes from Claude reviewing that earlier work. The README of Anthropic's Ralph Loop plugin for Claude Code calls this arrangement a "self-referential feedback loop."